Counsel checking someone else's work, such as outside counsel's draft, a motion to dismiss, or the other side's summary judgment brief, needs to know whether the evidence cited really proves each element. They also need to see where that chart is thin and what the strongest counterargument would be. Those element-by-element questions make up the audit in Step 6 of the civil workflow, which the `/claim-chart` skill in Anthropic's claude-for-legal repository runs in its review sub-mode.